**Q: I run campaigns in Klaviyo most days and want to know which campaign tools the Klaviyo plugin for Claude has before I add it. What's on the list?**

Five of the tools listed for the Klaviyo plugin in the Claude marketplace concern campaigns:

- `get_campaigns`
- `get_campaign`
- `create_campaign`
- `assign_template_to_campaign_message`
- `get_campaign_report`

Going by their names, the first two retrieve campaigns in plural and singular form, `create_campaign` makes a new one, `assign_template_to_campaign_message` attaches a template to a campaign message, and `get_campaign_report` fetches a report. The marketplace listing gives the tool names only, without parameters. These five are part of the 24 tools that the Klaviyo plugin lists in total.